**Q: Writing an onboarding runbook for my team. What are the exact clicks for setting workspace geo on Claude Platform, and can we postpone that step?**

It can't be postponed. Workspace geo controls where data is stored at rest and where endpoint processing occurs. It's fixed when the workspace is created, so setting it means creating a new workspace in the Claude Console:

1. Go to `platform.claude.com/settings/workspaces`.
2. Click **Create workspace**, which opens `platform.claude.com/settings/workspaces/new`.
3. Enter a name, confirm the value in the **Workspace geo** field, and click **Create workspace**.

Currently `"us"` is the only available value. These steps don't apply to Claude Platform on AWS or Claude Models on Google Cloud (Anthropic managed), where workspace geo isn't configurable.